Gunnar runs scheduled `claude -p` jobs that produce reports for a research team. Now and then a job exits with `Not logged in · Please run /login`, and he notices that the failures line up with moments when someone signs in again to the same claude.ai account and organization. His stopgap is a calendar note asking people not to sign in while jobs are running.

The cause is behavior in older Claude Code versions. Before v2.1.318, Claude Code removed the stored login during such a repeat sign-in, before saving the new one. The fix is to update Claude Code where that sign-in runs. Gunnar should find the installation used for the sign-in and bring it to v2.1.318 or later.